Everything in Git is the rule at a podcast hosting company. An engineer wiring Claude to the episode-publishing tools through Argo CD uses the company's own signing authority for certificates, and by habit she starts adding its Secret next to the other manifests.

For the Claude Enterprise MCP tunnel stack on Argo CD with your own CA (certificate authority), that Secret should stay out of the Application's manifests. Placed there, it could be removed by a prune or by a cascading delete. She keeps it separate from what the Application manages.

The CA's Secret is distinct from the one that the stack's setup component creates, which stores the certificates under the Application's name. After the first sync, she also sets `setup.skip: true` in the chart values and syncs again.